**`doc-shot` in html-plan**

`doc-shot` is an element of the html-plan plugin, which produces a plan as one HTML page. It works like `doc-mock`, the element that shows an HTML mockup in a frame, but it displays a screenshot named in its `src` attribute. The html-plan blocks reference says to use screenshots for UI that exists and mocks for UI that does not.

```html
<doc-shot src="before.png"></doc-shot>
```